Tobias, a freelance editor on a publishing team, asked in Slack which version of a chapter was final, and nobody replied. He never wrote that he was stuck, so he is unsure whether an automatically drafted daily update would mention the problem. The `standup` command in the partner-built Slack plugin (repository anthropics/knowledge-work-plugins) defines blockers broadly enough to include it.

When Claude sorts a user's recent messages into themes, the command counts three kinds of thing as Blockers: questions the user asked that went unanswered, issues raised, and explicit mentions of being stuck. Tobias's ignored question fits the first kind, even without the word "blocked". In the formatted update these items appear under `*Blockers:*`, a section that can read "None" when nothing qualifies.